A schoolteacher has finished a small study app and is now lost in the paperwork and settings screens required to publish it on iPhones. Kostiantyn Vlasenko faced the Apple Developer Program for the first time when shipping Respiro, the stress management app he began for the Built With Opus 4.6 Claude Code Hackathon.

He used Claude to guide him step by step. "When I got stuck, I could just take a screenshot and ask Claude, 'Hey, what should I press here?'" he said in Anthropic's May 1, 2026 profile. The same approach set up third-party services: Sentry for logging and Amplitude for analytics. He would report that sign-in was complete and supply the API key. By his own estimate, Claude got it on the first try 99 percent of the time; otherwise he refined and clarified the prompt, and a few more tries gave the result.